Argumentation Discussion is the grades 6–8 science phase in Anthropic's `k12-lesson-plan-creation` skill where students defend claims with data. They must cite specific data points, not just patterns, and the teacher pushes explicitly toward the crosscutting concept (CCC). When the teacher is confirmed to use the OpenSciEd curriculum, the class consensus model or tracking board is updated as part of the discussion. Evidence has to come from the investigation and not from prior knowledge.